`video status`, `video wait` and `video history` are the job-tracking commands for generated video in the QuickDesign CLI (`@quickdesign/cli`), and each takes the provider name as an argument:

```
video status <provider> <jobId>
video wait <provider> <jobId> [--timeout] [-o path]
video history <provider> [--limit] [--status]
```

`status` makes a one-shot check and `history` lists the jobs for a provider. `wait` resumes polling on a job started earlier, has a default timeout of 30 minutes, and optionally downloads the result.